**Q: What is Anthropic's Enterprise Search plugin, and where does it run?**

Enterprise Search is a plugin in Anthropic's `anthropics/knowledge-work-plugins` repository on GitHub. It lets you search your company's tools in one place, covering email, chat, documents and wikis, so you don't have to switch between apps to find something.

The plugin is designed primarily for Cowork, Anthropic's agentic desktop application, and it also works in Claude Code. That matches the repository as a whole, whose plugins are built for Claude Cowork and are compatible with Claude Code. Each plugin there bundles skills, connectors, slash commands and sub-agents for a specific job function.